**Topic lookups across sources in Cowork**

Cowork, a workspace in Claude linked to your tools through connectors and Claude in Chrome, can pull together all mentions of one project, person or issue across connected sources. A request about a single topic might read:

```
What else has been said about headcount planning? Pull from Slack, Notion, and anything on the dashboard related to hiring or team size.
```